**Recovering a conversation stuck on a thinking-block error**

A user of Claude Desktop on third-party (3P) can keep a conversation that fails on every message, if the cause is an LLM gateway changing the status code or body of the provider's thinking-block error. Such errors report an invalid signature or a block `bound to a different conversation`. The repair happens at the gateway, which must pass the provider's error along without modification. After that change, the next message the user sends in the stuck conversation succeeds.